**The parent proxy token file in srt-proxy**

`srt-proxy`, the standalone HTTP proxy of Anthropic Sandbox Runtime, takes the bearer token for its parent proxy from the file given by `--parent-proxy-token-file`. It reads that file anew for each tunnel and sends the token to the parent alone, as `Proxy-Authorization: Bearer`. The file can't be a pipe. To renew the token, rename a new file over the old one, because a request that reads a half-written file fails. When the file is bad at start, `srt-proxy` prints a warning on stderr, and requests fail with a 502 until the file holds a token.